# Decision guide: choices when connecting a Claude Tag gateway

A custom gateway is an endpoint that Anthropic calls with a Claude Tag identity token. These decisions follow the README of the sample in anthropics/claude-tag-wif-gateway-sample.

**Which address should be entered?** Use the gateway's https root URL, with no path and no query string. That URL is the token audience, and the console's connection check sends its requests to it directly. The console accepts no other address form.

**Run the check or skip it?** If the gateway is reachable from the internet, run it: open `claude.ai/admin-settings/claude-tag`, choose **Federated cloud access**, click **Connect a gateway** under **Gateways**, fill in **Gateway address**, select **This gateway checks that each token's subject belongs to your organization** (only if the gateway rejects every outside subject), and click **Run check and connect**. Skipping is meant for a gateway not yet reachable from the internet. No check runs in that case, but the root-URL rule still applies.

**Is a passed check enough?** No. Passing registers the gateway. Claude uses it after two further steps: the gateway goes into an Access bundle attached to the scope of the relevant channels, and that scope's custom instructions name its address.

**How should the gateway describe itself?** The sample serves `GET /list-services`, which returns the services available to the calling agent's principal so that the model can learn at runtime what is wrapped. The README treats this as one useful pattern and considers an OpenAPI spec equally valid. With the sample's route, name both gateway and route in the scope's custom instructions, as in the README's placeholder line: "Internal APIs are behind https://gateway.example.com. Call GET /list-services there to see what is available."